**Questions about verifying an MCP tunnel release before you deploy it**

*How many artifacts does a current MCP tunnel release for Claude Enterprise have me check?*
Three. Anthropic's release workflow signs the Helm chart and two container images: `tunnel-gateway`, which is the proxy, and `tunnel-client`.

*My notes from the research preview list only `mcp-proxy`. Why?*
They describe chart 2. In that chart, `mcp-proxy` was the proxy image, and a tunnel client image was not part of it. A checklist copied from those notes has the wrong proxy name for the current release and omits `tunnel-client`.

*Will my deployment tool reject an unsigned image for me?*
No. Helm, Argo CD and Docker leave these signatures unchecked, so you verify them yourself before each install or upgrade. During an upgrade, change no file until the release passes verification.

*Does the deployment method matter?*
The tunnel stack has two setups: Helm, which deploys on Kubernetes, and Docker Compose, which deploys on a Linux host. Neither Helm nor Docker checks signatures, so verification belongs in both. Each setup also has you make a test tool call.

*Can I read the digests from the registry?*
Take the chart version and the three digests from the MCP tunnel releases page instead. Older signed releases also pass the signature check, so a valid signature does not show that you have the release you intended. Every digest begins with `sha256:`.

*What if the signing identity changes?*
The releases page then gives the new value for `--certificate-identity-regexp`.

*Once a release is verified, can I move a chart 2 install onto it?*
Not in place. A tunnel whose page shows "This is a beta tunnel" has to be replaced by a new tunnel, set up next to the old install under the name `mcp-tunnel-3`.